If even a minimal, well-formed request to Claude Opus 5.6 gets a 400 from the Claude API, the cause may sit outside the payload. Opus 5.6 (unless the organization is authorized), Claude Mythos 5, 5.1 and 5.2, and Claude Fable 5, 5.1 and 5.2 carry a data retention requirement. Switching to a model that lacks it, for example `claude-opus-5-5`, avoids the error, and enabling retention is the alternative if the organization decides on it. The setting to inspect is organization retention: below 30 days, or zero data retention (ZDR).